Halting one work item in a self-hosted Claude Managed Agents environment takes two IDs, the work item's and the environment's. You get `work.state` back from the call. Make the request from outside the worker host, with `x-api-key` and the beta header `managed-agents-2026-04-01`, through any of these interfaces:

```
REST: POST /v1/environments/{id}/work/{work_id}/stop
CLI:  ant beta:environments:work stop
SDK:  client.beta.environments.work.stop(work_id, environment_id=)
```

In the SDK, `stop` takes `work_id` first and `environment_id` by name.